**Is there ever a point in a Claude Enterprise MCP tunnel leak response where the Owner should leave all certificates alone?**

Yes, when three conditions are all true:

1. A case applies in which a proxy may serve an old or new certificate authority (CA) beyond the printed ones: a failed or unfinished replacement, a lost CA, a previously connected install printing nothing or a fingerprint missing from **Certificates**, or a return to the old CA.
2. A running proxy might still serve that CA.
3. You have no record of its fingerprint.

That CA then accounts for one certificate in the comparison. The Owner revokes no certificate on the tunnel, contacts your Anthropic account team, and still checks the tokens. If any condition is false, the allowance doesn't apply.